Lucía, a contractor finishing an MCP client for an architecture firm, has polled a long tool call until it reports that it is done. She is looking for a separate request to download the output.

No extra call is needed. Under the Model Context Protocol (MCP) Tasks Extension proposal SEP-2663 (created 2026-04-27, status Final), a task is an asynchronous handle for a `tools/call` request. When the work finishes, the server stores the final `CallToolResult` and moves the task to the `"completed"` status. On the next `tasks/get`, it returns the tool result inlined in the task object's `result` field:

```json
{
  "jsonrpc": "2.0",
  "id": 8,
  "result": {
    "resultType": "complete",
    "taskId": "786512e2-9e0d-44bd-8f29-789f320fe840",
    "status": "completed",
    "createdAt": "2025-11-25T10:30:00Z",
    "lastUpdatedAt": "2025-11-25T10:50:00Z",
    "ttlMs": 3600000,
    "pollIntervalMs": 5000,
    "result": {
      "content": [
        { "type": "text", "text": "Hello, Luca!" }
      ],
      "isError": false
    }
  }
}
```

Lucía reads the inner `result`. The current MCP specification takes precedence over this record of the accepted design.